**MCP protocol version 2025-11-25 in the Java quickstart client**

MCP protocol version 2025-11-25 is the revision of the Model Context Protocol (MCP) that the Java quickstart chatbot client uses. It is the version supported by the latest stable release of the MCP Java SDK. The Java client connects to any MCP server that accepts 2025-11-25. A server that accepts only the later 2026-07-28 version is out of its reach, so the client cannot connect to such a server.